**A teammate says the UDP buffer size message from cloudflared is what broke our MCP tunnel and wants to fix it first. Is she right? We're on Claude Platform.**

That message is not an error. When cloudflared warns about UDP receive buffer sizes, it is offering a QUIC tuning hint, so it is the wrong lead to chase for a connection failure in an MCP tunnel (a research preview feature).

The cloudflared log is still the correct first place to look. Use it to check the common causes of a tunnel that won't connect: a `TUNNEL_TOKEN` that is missing, expired, or copied incorrectly, and a firewall blocking outbound TCP/UDP on port 7844 to the tunnel edge.